Revenue manager Ivan is building a dashboard of who won which sale and when support cases were closed. His HubSpot data arrives without owners, win flags or case closing dates.

Those fields are not defaults. According to the hubspot-api reference in Anthropic's claude-tag-plugins repository, a HubSpot CRM API request without `properties=` returns, for deals, `hs_object_id`, `createdate`, `hs_lastmodifieddate`, `dealname`, `amount`, `closedate`, `pipeline` and `dealstage`. Tickets return `hs_object_id`, `createdate`, `hs_lastmodifieddate`, `subject`, `content`, `hs_pipeline`, `hs_pipeline_stage` and `hs_ticket_priority`.

Properties such as `hubspot_owner_id`, a deal's `hs_is_closed_won` or a ticket's `closed_date` must be requested by name:

```
GET /crm/v3/objects/deals?properties=dealname,amount,hubspot_owner_id,hs_is_closed_won
GET /crm/v3/objects/tickets?properties=subject,hubspot_owner_id,closed_date
```

Ivan also notes the spelling: deals use `closedate`, while tickets use `closed_date`.